**How does a tool runner function say "still working"?**

*In Python I use the SDK's tool runner with `@beta_async_tool`. What should my function return so that Claude carries on while the job runs?*

Nothing it returns will do that. A tool function in the SDK's tool runner can't return a running result, the `tool_result` block with `status: "running"`. Also, `@beta_async_tool` concerns async functions in your code and is unrelated to the Messages API's async tools feature.

The runner doesn't handle the wait tool either. It treats a call to `wait` as a call to an unknown tool and answers with an error such as `Error: Tool 'wait' not found`.

For async tools, which need Claude Opus 4.8 or newer, write the tool loop yourself and call the Messages API directly. Your code tracks running calls and sends each result when it's ready.